`request_too_large` is the error, returned with status 413, for a request to Anthropic's Messages API or Token Counting API that goes past the request size limit. On the native Claude API that limit is now 128 MB, up from 32 MB, so an oversized request there receives:

```
413 request_too_large
```